# Claim Check: Reading the Spotify Claude Agent SDK Results Precisely

Each statement below concerns Spotify's background coding agent, built on the Claude Agent SDK, and is tested against Anthropic's customer case study.

**"Spotify cut all engineering time by 90%."** This is overstated. The reported saving was up to 90%, it concerned complex code migrations, and the baseline was the time engineers would spend writing them manually.

**"The agent produced more than 650 pull requests a month."** This is accurate, and the figure is narrower than it sounds, since it counts agent-generated pull requests merged into production.

**"The agent only made simple edits."** The listed work says otherwise. It included converting Java AutoValue classes to Records, managing framework upgrades with breaking changes, and making configuration updates that require codebase awareness, all previously challenging to automate.

**"Claude completed the gRPC project with no human involvement."** That is incorrect. In the effort to enforce explicit context propagation for all of the company's Java gRPC services, Claude automated a majority of the implementation and engineers still reviewed it. Done by hand, this complex, breaking change would in many cases have needed several hours and deep gRPC knowledge for each service.

**"Spotify built its own interface for interactive coding."** It did not need one. The focus on automated background coding over interactive development removed the need for custom user interfaces. Customization came through Claude Code's hooks system, which enabled deterministic pre- and post-agent actions.

**"Spotify worked alone."** Its engineers collaborated with Anthropic's Applied AI team on best practices. The team's reasons for selecting Claude Code were that it proved easy to prompt, effective at navigating codebases and straightforward to integrate with existing infrastructure.